**The server API key and the environment key after a compromise**

The server API key of self-hosted Claude Managed Agents lets code that holds it unpause agents. The environment key of a worker that polls for work is an example of a credential that a sandbox might be able to read. After you stop a sandbox by hand and force-stop its work item (the session's entry in the environment's queue), go through each credential the sandbox could read, revoke it, and put a new one in its place.